**How to define a function for Claude and read its call (Python SDK)**

To let Claude call your own function through the Messages API, describe the function in the `tools` parameter. Each definition is an object with three fields: `name` identifies the tool, `description` says what it does, and `input_schema` lists its arguments. Such a user-defined tool is a client tool, meaning that your application executes it.

```python
client = anthropic.Anthropic()

tools = [
    {
        "name": "get_weather",
        "description": "Get the current weather for a given location.",
        "input_schema": {
            "type": "object",
            "properties": {
                "location": {
                    "type": "string",
                    "description": "City and state, e.g. San Francisco, CA",
                }
            },
            "required": ["location"],
        },
    }
]

response = client.messages.create(
    model="claude-opus-5-6",
    max_tokens=1024,
    tools=tools,
    tool_choice={"type": "auto", "disable_parallel_tool_use": True},
    messages=[{"role": "user", "content": "What's the weather in San Francisco?"}],
)
tool_use = next(block for block in response.content if block.type == "tool_use")
```

Give the description real attention, because Claude chooses when to call a tool by weighing the user's request against it.

A response that calls a client tool has `stop_reason: "tool_use"` and holds one or more `tool_use` blocks. Each block has an `id` for the call, the `name` of the tool, and the arguments in `input`. The last line above picks out the first such block. A single response can call several tools at once, which is known as parallel tool use, so the request sets `disable_parallel_tool_use` to `True` to ask for no more than one call per turn.

Your code then runs the lookup and sends the outcome back as a `tool_result` block in a second request, which lets Claude answer the original question.